**Getting a skill-generated file onto the local machine**

When a Skills request on the Claude API finishes, the new spreadsheet is not yet on disk, because skills like `xlsx` produce their output inside Claude's code execution environment. Bringing it over takes two steps, per the October 14, 2025 Claude Cookbook Skills tutorial. First, the application reads the created file's identifier, called `file_id`, from the response. Second, it fetches the file by that identifier. The service that performs this download is the Files API, a beta feature in that tutorial, enabled with `files-api-2025-04-14`.